Someone who does not work on M&A deals, board and corporate governance, public company compliance or entity management is pointed to `/legal-builder-hub:related-skills-surfacer` in the opening lines of setup. Those lines form a short preamble, capped at 3-4 lines, that comes ahead of every interview question and ends by asking "Quick or full?" Nothing further is to be displayed until the user has chosen. This opening is prescribed for Claude by the `cold-start-interview` skill, the setup interview of the corporate-legal plugin in Anthropic's claude-for-legal repository.